An insurance company's staff lawyer defends lawsuits almost every day, but this month the company is the one suing. She wonders which way a proof chart will be oriented if she does not specify.

In civil mode, the `/claim-chart` skill from the litigation-legal plugin of Anthropic's claude-for-legal repository reads the `## Side` heading in her practice profile for its default posture. A value of `plaintiff` defaults to mapping the prima facie case, which means proving the elements. A value of `defense` defaults to mapping gaps and affirmative defenses, which means disproving or avoiding the elements. If her profile says `defense`, that default would not fit the new lawsuit. The skill therefore tells Claude to confirm that the posture matches the particular matter before starting, which gives her the chance to switch to the plaintiff's prima facie case.